Buy-in comes when people have developed their own judgment during a project, and a group drawn from different functions builds something better than one person working alone. Those two points support a recommendation for organizations taking up AI: assemble a cross-functional team wherever possible. The recommendation was made by Kristy Crabtree, Global Lead of Technology for Programs at the International Rescue Committee (IRC), in a conversation with Anthropic about the offline health dashboards that the IRC created with Claude in Burkina Faso.